Two numbers puzzle a protein scientist tidying his results. One is a recovery percentage worked out from other readings. The other output is a list of peaks that software integrated from the signal. Neither is a raw reading, and he assumes they share a home.

They go to different places. The decision tree in the field classification guide of the instrument-data-to-allotrope skill (Bio-Research plugin, anthropics/knowledge-work-plugins) splits computed values by origin when mapping to the Allotrope Simple Model (ASM):

```
A COMPUTED VALUE?
├── From other measurements → calculated-data-document
└── From processing algorithm → processed-data-document
```

His % recovery came from other measurements, so it goes to `calculated-data-document`. The integrated peaks came from a processing algorithm, so they go to `processed-data-document`. The deciding question is how the value was produced.